**`TELEGRAM_STATE_DIR`**

`TELEGRAM_STATE_DIR` is the setting that lets Anthropic's Telegram plugin for Claude Code run more than one bot on a single machine. The user points it at a different directory for each instance. According to the plugin's README, this is the way to run multiple bots that have different tokens and separate allowlists.